After a service account is added to a workspace with `POST /v1/organizations/service_accounts/{service_account_id}/workspaces` in the Claude API, the response describes the membership. It identifies the account in `service_account_id` (`svac_...`), the workspace in `workspace_id` (`wrkspc_...`), the role in `workspace_role`, the creator in `created_by_actor_id`, and whether the membership is `implicit`. With `type` set to `"service_account_workspace_member"`, this response object is called `ServiceAccountWorkspaceMember`.